**Automatic recheck after Test permissions**

**Test permissions**, offered in the configuration window of Claude Desktop 20.3155.0 or later for the local Microsoft 365 connector on 3P, lists the permissions that aren't approved yet, and its result includes a link to Microsoft's approval page. If the admin opens the approval page from that link and then returns to the configuration window, the window checks the permissions again by itself.